The contact email address for Claude Models on Google Cloud (Anthropic managed) is the address you enter in the Anthropic setup flow when you set up your Anthropic organization. Anthropic uses it for setup and service notices. It gains a second use if you enable HIPAA readiness: Anthropic then also records the address with your acceptance of the Business Associate Agreement (BAA).